The Informatica plugin's listing in the Claude marketplace includes example prompts for its catalog discovery features. For finding governed data, the example is "Find certified tables with customer revenue data and tell me who owns them". For checking sensitivity before querying, it is "Is the customer_email column in the billing schema classified as sensitive, and what policies apply to it?" The plugin works with Informatica Intelligent Data Management Cloud.